**Before I deploy the Vercel self-hosted sandbox demo for my team: who can end up running sandboxes on my Vercel account?**

Anyone who can create a session in your workspace using the self-hosted environment's `environment_id`. The Vercel self-hosted sandbox quickstart in anthropics/claude-quickstarts warns about this directly: each such person gets a Vercel Sandbox on your Vercel bill. The quickstart's wording is "The environment is the unit of trust." The mechanism is that a session on that environment puts work in its queue, and your webhook function drains the queue and runs claimed sessions in Vercel Sandboxes.